A market research consultant pictures an assistant that chooses its own method, looks something up online, reads a report, asks another system for data, and hands back a result in a fixed shape. He would like to see all of that chained together once before attempting it. The webinar "Claude in Microsoft Foundry: Tool Integrations in Practice" demonstrates such a build, using Claude in Microsoft Foundry hosted on Azure. The agent in the demonstration uses tool search to pick the right tool. It searches the web, pulls in a document, and calls an external tool through the MCP connector. Finally, it returns a result shaped with structured outputs. Since the session builds its workflows from scratch, the consultant can watch the whole sequence come together in one agent.